When counting licenses for a Claude Team or Enterprise organization, include one for the account that holds the Primary Owner role, since that seat takes a license from the plan. The count for this role never goes above one. Both Team and Enterprise organizations are limited to a single Primary Owner, the role that can provision new seats.